**`com.anthropic.claudecode` and `HKLM\SOFTWARE\Policies\ClaudeCode`**

The `com.anthropic.claudecode` domain on macOS and `HKLM\SOFTWARE\Policies\ClaudeCode` on Windows hold Claude Code's MDM policy. When `sshHostAllowlist`, `disableDesktopLocalSessions` or `disableSshSavedPasswords` is delivered by MDM for Claude Desktop, it belongs there and not in Desktop's own device management policy. On a computer that has both a Claude Code MDM policy and a managed settings file, set these keys in the policy. Where the policy sets any policy key, Desktop by default ignores these three keys in the file.